**Bare `ant apply --yes` in the Linear quickstart**

`ant apply --yes`, run bare with no directory names after it, is the `ant` CLI command that the Linear × Claude Managed Agents quickstart uses to publish an agent change. The agent is defined in `agents/linear-assistant.md`. After that file has been edited, the command publishes the edit as a new agent version. The quickstart's CLAUDE.md names this step when it describes adding extensions to a working bridge.

```bash
ant apply --yes
```